**Review comments on a one-click install flow for local MCP servers**

The change under review adds one-click installation of local servers to a Model Context Protocol (MCP) client. It shows a confirmation dialog, but the dialog shortens long commands to one line and carries no warning. These comments measure it against SEP-1024, the Final MCP proposal created on 2025-07-22.

**Comment 1: the shortened command.** SEP-1024 requires the exact command without truncation, plus all arguments and parameters. Two of its stated benefits depend on that. Its defense against supply chain attacks is visibility into installation commands, and its defense against privilege escalation is that users can spot and refuse a command requesting elevated privileges. A user cannot reject a request that was cut from the display.

**Comment 2: the missing warning.** The dialog must warn that the operation may be dangerous. Clear warning language is also one of the three ways the proposal mitigates residual risk, alongside recommended extra security layers and ongoing security research and community awareness.

**Comment 3: the category of these defects.** Both problems are what SEP-1024 calls implementation gaps, in which a client implements the controls incorrectly. It is one of three residual risks that the proposal names.

**Comment 4: what a corrected dialog leaves open.** The other two risks survive the fix. Users may approve malicious commands despite warnings (user override), and attackers may disguise commands as legitimate (sophisticated obfuscation). SEP-1024 recommends additional layers such as sandboxing and signatures, which would suit a follow-up change.

Before merging, check the current MCP specification, since SEP-1024 does not reflect changes made after it was finalized.